An organization that uses Google Workspace will find it listed as an alternative in the connector table of Anthropic's Legal Productivity Plugin, from the knowledge-work-plugins repository. The MCP server that the plugin includes in the same row is Microsoft 365. Both products fall under the office suite category, which the plugin's files refer to as `~~office suite`.